**Looking up one Zoom subscription by its number**

When a subscription number is known and the details of that subscription are needed, the Zoom Commerce API provides a GET endpoint that takes the number as the last path segment:

```http
GET /commerce/subscriptions/{subscriptionNumber}
```

Paths in this API are relative to the base URL `https://api.zoom.us/v2`. The rest-api skill of the partner-built Zoom plugin for Claude, in the repository anthropics/knowledge-work-plugins, records the operation ID of this lookup as `getSubscriptionDetails`.